With a demo two days away, a solo developer of a board-game rules assistant wants to see his agent split up a large rulebook comparison. He hasn't created any helper agents and assumes he must build several first.

He doesn't have to. In Claude Managed Agents (beta, header `managed-agents-2026-04-01`), the smallest multiagent configuration in an agent's definition is:

```json
{
  "multiagent": { "type": "multiagent_20261001" }
}
```

By default, this enables two settings. `subagents` lets the agent delegate tasks and read the reports. `workflows` lets it write a program that runs many agents in the background. Each of the two also has `inline_agents` enabled, the setting for agents that the agent or a workflow defines itself. The helpers can therefore be defined as the work is handed out. This type isn't available on Amazon Bedrock, which takes only `coordinator`.